**We have regional hosts like `eu.api.example.com`. Do I need to enumerate every nested subdomain for Claude Tag?**

A single wildcard handles them. In the Claude Tag API (beta, Claude Enterprise organizations only), a credential's `allowed_hosts` list decides which hosts receive the secret. The entry `*.example.com` matches every host under `example.com` at any depth, so `api.example.com` and `eu.api.example.com` both qualify. The bare `example.com` is excluded, so give it a separate entry if Claude calls it:

```json
{"allowed_hosts": ["*.example.com", "example.com"]}
```

A plain entry works differently. `api.example.com` matches that exact host and nothing else, which means it wouldn't cover `eu.api.example.com`.